**Allow rules after a move to the Enterprise Admin Console**

Restrictions such as `permissions.deny` and `permissions.ask` can be copied into the JSON on the Enterprise Admin Console's **Claude Code** page, but allow rules have no such path. To keep control of them, an administrator leaves managed settings on developers' computers beside the console. On Claude Code 2.1.337 or later, the computer's values continue to hold once the developer has signed in. Besides the allow rules in `permissions.allow`, the same arrangement covers the default permission mode, `agent`, and `skillOverrides`, none of which the console can set.